For Claude to learn how you want legal documents summarized, its training data has to show the input together with the right output. That means taking the examples where Claude's summary had problems and placing each original legal document alongside a summary you have corrected. If Claude missed a critical detail in a contract, the contract goes in with your fixed summary. Assembling this material is the "curate a dataset" step of fine-tuning, the custom training of Claude that Amazon Bedrock alone offers at present.